The WeInc connector for Claude remains useful after a site is published. Asking "any new enquiries?" lets the owner read what visitors sent through the site's contact form. The question "is my site on Google?" shows whether search engines can read the site. A user can also get a printable QR code that opens the site. All three requests are made in the Claude chat.